When a storm warning goes out, a utility company's outage-report summarizer goes from a trickle of Claude API calls to a flood within minutes. The developer's error handler treats a 529 as the sign of a traffic surge and treats a 429 as a separate case, yet recent surges have been landing in the 429 branch.

An August 11, 2025 Claude Platform release note explained this behavior. It warned that some customers might encounter 429 `rate_limit_error` errors following a sharp increase in API usage, because of acceleration limits on the API. Similar scenarios had previously produced 529 `overloaded_error` errors. The trigger described was the sharpness of the rise in usage, which matches a storm-driven burst. The developer should update the handler so that a 429 `rate_limit_error` is also recognized as a possible result of a sudden jump in traffic, alongside the existing 529 `overloaded_error` logic.